# How to troubleshoot `${CLAUDE_PLUGIN_ROOT}` in a Claude Code plugin command

`${CLAUDE_PLUGIN_ROOT}` is an environment variable, available in plugin commands, that resolves to the absolute path of the plugin directory. The plugin-features reference of the command-development skill in Anthropic's plugin-dev plugin (GitHub repository anthropics/claude-plugins-official) addresses three situations. This command from that reference uses the variable in both common ways: bash execution, written as `!` followed by a command in backticks, and a file reference, written with `@`.

```markdown
---
description: Analyze using plugin script
allowed-tools: Bash(node:*), Read
---

Run analysis: !`node ${CLAUDE_PLUGIN_ROOT}/scripts/analyze.js`

Read template: @${CLAUDE_PLUGIN_ROOT}/templates/report.md
```

## If the variable does not expand

1. Confirm that the command is being loaded from a plugin.
2. Check that bash execution is allowed.
3. Compare what you typed with the exact syntax, `${CLAUDE_PLUGIN_ROOT}`.

## If you get a "file not found" error

1. Look in the plugin directory and verify that the file is there. For the command above, that means `scripts/analyze.js` and `templates/report.md`.
2. Make sure the path is right when read relative to the plugin root.
3. Check that the file's permissions allow it to be read or executed.

## If the path contains spaces

Leave it as it is. The reference says that bash commands handle spaces automatically and that file references work with spaces in paths, so no special quoting is needed.